# Code review: a bash script that pages through Managed Agents threads on Amazon Bedrock

The submitted script fetched "page two" of a session's threads from the beta Claude Managed Agents API:

```bash
curl "https://bedrock.$AWS_REGION.amazonaws.com/anthropic/v1/sessions/$SESSION_ID/threads?page=2" \
    --user "$AWS_ACCESS_KEY_ID:$AWS_SECRET_ACCESS_KEY"
```

**Comment 1: signing is missing.** Anthropic's reference call signs with AWS SigV4. Add `--aws-sigv4 "aws:amz:$AWS_REGION:bedrock"` and send the session token as `x-amz-security-token`.

**Comment 2: `page=2` is not a cursor.** The `page` parameter takes an opaque value from the `next_page` field of a prior response, and it only moves forward. Such values fit the pattern `^page_[A-Za-z0-9_-]+$`. Leave `page` off the first request, since it is optional.

**Comment 3: choose a page size.** The rest of the script assumes at most 100 rows per call, yet the default for `limit` is not fixed. Send `limit=100`. Anything from 1 to 1000 is allowed.

**Comment 4 (non-blocking): headers.** `anthropic-version` (a string) and `anthropic-beta` (an array of AnthropicBeta values) are optional on this endpoint. I suggest matching the reference request, which sends `2026-10-21` and `managed-agents-2026-04-01`.

**Comment 5: define the stop condition.** The response leaves out `next_page` when nothing remains, and the loop should end there.

The revised follow-up request, where `CURSOR` holds the previous `next_page` value:

```bash
curl "https://bedrock.$AWS_REGION.amazonaws.com/anthropic/v1/sessions/$SESSION_ID/threads?limit=100&page=$CURSOR" \
    -H 'anthropic-version: 2026-10-21' \
    -H 'anthropic-beta: managed-agents-2026-04-01' \
    --aws-sigv4 "aws:amz:$AWS_REGION:bedrock" \
    --user "$AWS_ACCESS_KEY_ID:$AWS_SECRET_ACCESS_KEY" \
    -H "x-amz-security-token: $AWS_SESSION_TOKEN"
```